**Comparison: What Intake Produces and What It Leaves to `quote-build`**

Anthropic's Claude for Manufacturing plugin divides work on a request for quotation (RFQ) between skills. The `customer-inquiry-intake` skill stops at three outputs: its registers of missing and ambiguous requirements, the questions to the customer, and the bid/no-bid recommendation. The estimating work belongs to `quote-build`, after the later checkpoint called Gate 3.

| Item | `customer-inquiry-intake` | `quote-build` |
|---|---|---|
| Machine hours, setup and cycle times | Not produced | Produced after Gate 3 |
| Per-operation work content | Not produced | Produced after Gate 3 |
| Comparables analysis and costing | Not produced | Produced after Gate 3 |
| Per-line recommendation fields | Writes them | Reads them to pick lines to quote |

The skill explains the boundary: an hours figure written at intake "would be a second, unlabelled estimate of the same job," and the quote would have to pick between the two.

Intake does use cost evidence. Its score draws on capability, the constraint check and the actual cost of comparable closed work orders, chosen over standard cost because it reveals whether a similar job made money. It cites the work order, date and outcome. Each comparable is dated to its closing and its age is stated, since an older job was priced in another material market.

What intake passes forward lives in form fields. Every line has a `line_recommendation`, the inquiry rolls up to `bid`, `no_bid` or `partial`, and each `would_change_recommendation` entry names the line it moves. A conclusion like "No-bid line 1" must never exist only in prose. The `open_questions` field serves later chats: it holds the question email verbatim, numbered as sent, so replies can be matched to questions, and it holds the estimator's version if they say they changed the text before sending.